**Does choosing "Anthropic managed" over "Google managed" on Google Cloud get me more tool runner coverage? We also have a Foundry team asking.**

No, the two Google Cloud offerings match. Claude Models on Google Cloud (Anthropic managed) and Claude Models on Google Cloud (Google managed) both support the SDK tool runner with the Messages API only, in beta, for all models. Microsoft Foundry has the same coverage, so your Foundry team gets the same answer.

On these three platforms you can use the tool runner to run tools when Claude calls them and to manage conversation state in Messages API requests. Tool runner support for Managed Agents is limited to the Claude API and Claude Platform on AWS, where it is also beta.